**Third-party dependency register: signing in with Claude**

**Dependency.** Signing in with Claude, from Anthropic.

**Purpose in our system.** It is a login option through which Claude users become users of our scheduling application. A person signs up or signs in with a Claude account, and can begin from our connector in Claude or from our app or website.

**Maturity.** Beta Service, meaning prerelease software. Endpoints, parameters and behavior can change while the beta lasts, and the feature might not be suitable for production use. The owning team should budget time for adapting to changes.

**Governing terms.** Two sets apply: our agreement with Anthropic, of which the Commercial Terms of Service are an example, and the Service Specific Terms.

**Prerequisites.** A Claude Console organization on the first-party Claude API, `api.anthropic.com`.

**Registered resources.** One OAuth app, created by registering the product, and the client ID that comes with it. The connector team and the web team use the same app, so the register lists a single entry for both.

**What the dependency does not cover.** A user's approval of a sign-in gives us no right to use Claude on that user's behalf and no way to bill them. Finance asked whether this entry would let customers pay for the Claude usage inside our product. It would not. That capability belongs to Linked billing, a separate feature, which would be recorded on its own line if we adopt it.

**Review trigger.** Revisit this entry when the beta's endpoints, parameters or behavior change.